Choosing a specific workspace during an OIDC federation token exchange became possible in Anthropic's Ruby SDK on 2026-05-05 with version 1.38.0. One day earlier, the SDK had gained several authentication options and environment-based headers: setting headers via env, auth profiles, interactive OAuth and Workload Identity Federation all shipped on 2026-05-04 in version 1.37.0.